A freelance consultant is budgeting for a year of bylined articles and asks what the conventional route, with a human interviewer and editor, would cost in money and time.

Anthropic's Pressmaster case study describes that traditional thought leadership process as the problem Pressmaster, a startup on the Claude Platform, set out to fix. It required hour-long interviews every week, several rounds of editing and approval cycles, and then separate repurposing for LinkedIn, newsletters and other channels. One long-form piece could cost $500 to $2,000 before any distribution work began. Producing the whole set of content took one to three weeks. The case study argues that founders and executives usually have publishable opinions but lack time, so this process kept many of them from publishing.